Three destinations handle traffic that isn't covered by Enterprise Frontier Safeguards (EFS) at a platform offering it on Claude Platform:

- **Workspace for ZDR traffic:** serves customers who get zero data retention (ZDR) instead of EFS.
- **Workspace without EFS:** serves customers who have neither EFS nor ZDR.
- **Internal organization:** serves the platform's own use of Claude, and these requests carry no user profile ID.

None of these requests go through the workspace with EFS on.